**The `apify-actorization` skill**

`apify-actorization`, part of the Apify plugin for Claude, converts existing projects into Apify Actors, which are serverless cloud programs. The method depends on the project's language:

- JavaScript/TypeScript: the SDK, with `Actor.init/exit`
- Python: an async context manager
- Any language: a CLI wrapper

The plugin's listing uses the verb "Actorize" for this conversion.